A man who runs a small bicycle repair shop knows he should post online regularly, but he never decides what to say or when to say it. Weeks pass with nothing new on his accounts. He wants help with both halves of the job: working out the content and setting the timing.

One option in the Claude marketplace is a plugin called Social Media & Scheduling - Automations.app, found at claude.com/marketplace/plugins/social-media-scheduling-automations-app. Its listing says it plans social media content and social media scheduling with 10 skills. That description matches his two gaps, since the plugin covers what to post and also when to post it. The listing adds that the plugin turns a website URL, article, or launch into two weeks of posts, so his shop's website could serve as the starting material.